Gamma's entry in the Claude marketplace lists three tools under its "Tools" heading: `generate`, `get_themes` and `get_folders`. The listing gives these names without describing their parameters. Gamma itself is a plugin for creating presentations, documents, social media posts and websites with AI directly from Claude, and these three are the tools its page on claude.com names.